# The `Skill` deny rule in Claude Code

`Skill`, written alone as a deny rule, denies the Skill tool in Claude Code. Since that is the tool through which Claude invokes skills, the rule disables all skills for Claude. It is added to the deny rules in `/permissions`:

```text
# Add to deny rules:
Skill
```

The rule carries no parentheses and no skill name.